Priya builds weather dashboards and has just attached a small interactive chart to a tool on her local MCP server. She wants proof that the wiring is right before she spends an afternoon on hosting. An MCP App, which is interactive UI that an MCP server renders inside a Claude conversation, can be checked without any host.

A host that supports MCP Apps relies on two server responses. It discovers the UI from the `_meta` on the tool in `tools/list`, and it loads the HTML through `resources/read`. Priya can send both requests herself with `curl`, as POSTs to her local endpoint, such as `http://localhost:3000/mcp`. If the tool entry names a `ui://` resource and reading that URI returns her HTML, the server advertises the UI the way a host expects. Seeing the chart drawn still takes an MCP Apps host, such as the Claude desktop app.